# Decision guide: a Glean call failed

This guide follows the Glean API reference of the enterprise-search skill in Anthropic's claude-tag-plugins repository. Requests go to `${GLEAN_BASE_URL}/rest/api/v1/...` with a bearer token, and the response's body type and status indicate what to do next.

**Is the body HTML rather than JSON?** On any status, this almost always means that `GLEAN_BASE_URL` points at the web UI host instead of the API/backend host. Check that variable.

**Is the status `400`?** The request is malformed. A bad cursor (the opaque pagination token from an earlier response) or a missing required field are typical causes. Real Glean usually sends an empty or unstructured body here, while Glean-compatible backends may return `{"detail": "..."}`.

**Is the status `401` or `403`?** The trouble is the credential, which either is not configured or lacks access.

**Is the status `422`?** The query itself is invalid, with unparseable operators or an unknown enum value.

**Is the status `408`?** The search timed out. Retry with a narrower query, or add a datasource filter that restricts the search to a source app.

**Is the status `429`?** The caller is rate limited. Back off, then retry once.

Of these statuses, only `408` and `429` come with retry instructions in the reference, and the instructions differ: a timeout calls for a changed, smaller search, while a rate limit calls for waiting and a single further attempt.